**I assumed `assume_role` on the Claude apps gateway was only for cross-account Bedrock. We have just one AWS account. What would the config for per-developer cost attribution look like?**

A second account isn't needed: the assumed role can live in the gateway's own AWS account. In `gateway.yaml`, leave the Amazon Bedrock upstream's `auth` block empty, point `role_arn` at the role, and set `session_name`:

```yaml
upstreams:
  - provider: bedrock
    region: us-east-1
    auth: {}
    assume_role:
      role_arn: arn:aws:iam::123456789012:role/claude-gateway-bedrock-user
      session_name: email              # or sub
```

With this setup, the gateway's own role does nothing but call STS to assume the named role. Each developer's model requests are signed with a session named by their email, or by their user ID if you choose `sub`. The gateway must run Claude Code v2.1.281 or later.